A log collector on a flaky network at a manufacturing plant downloads the organization's Claude events. After every timeout it throws away its progress and starts from the top, for fear that its saved position is spent.

The restart is unnecessary. In the Compliance API, a cursor or page token (the position marker for the next request) from a successfully returned page remains valid. A request that fails with a 5xx, a timeout, or a network error does not advance the position. The collector retries the same request with the same cursor, such as the same `after_id` on the Activity Feed.

It should move to the next cursor only after storing the page that the cursor points past. Longer pauses need care on the local session endpoints, where walks through the pages should finish within 24 hours.